**Building `StructuredMessageCreateParams` with local validation off**

`StructuredMessageCreateParams<BookList>` holds a Claude Java SDK structured outputs request whose schema is derived from the `BookList` class. It is built from `MessageCreateParams.builder()`. Passing `JsonSchemaLocalValidation.NO` as the second argument of `outputConfig` skips the SDK's own schema check, while the API still validates the schema.

```java
import com.anthropic.core.JsonSchemaLocalValidation;
// ...

static class BookList {
    public List<String> books;
}

void main() {
    StructuredMessageCreateParams<BookList> createParams = MessageCreateParams.builder()
        .model(Model.CLAUDE_OPUS_5_6)
        .maxTokens(2048)
        .outputConfig(BookList.class, JsonSchemaLocalValidation.NO)
        .addUserMessage("List some famous late twentieth century novels.")
        .build();
}
```